After an acquisition, a fitness-coaching company has two identity systems: SPIRE, and a commercial SPIFFE product whose tokens last four hours. Workloads on the first reach the Claude API, and those on the second are turned away.

Under Workload Identity Federation, Anthropic's token-exchange endpoint rejects any identity token whose lifetime exceeds the federation issuer's configured maximum, which is 1 hour by default. The check applies to JWT-SVIDs (signed workload tokens) from every SPIFFE implementation, so the commercial product's lifetime has to be at or below that maximum too.

In SPIRE, two places set the lifetime and both must respect the limit: any override on a registration entry, and the server-wide default in `server.conf`:

```text
server {
    default_jwt_svid_ttl = "5m"
    # ...
}
```

SPIRE's built-in default is 5 minutes, short enough to require continuous rotation, which spiffe-helper provides.